**How business-pulse scales with connectors**

Business-pulse is a skill in Anthropic's small-business plugin that builds a one-page business snapshot, the pulse, from whichever connectors the owner has connected. A connector is a link to a tool such as QuickBooks, HubSpot or Google Calendar. The skill is written to degrade gracefully: "one connector gives a partial pulse, the full stack gives the full picture." Its output includes only sections where real data exists and omits headers for connectors that weren't available.